Getting a spokesperson to think through answers before an interview, instead of just reading a brief passively, was the purpose of an interactive quiz app made at the venture capital firm Airtree. Its starting material was a dense media briefing document, from which key messages, insights and data points were extracted. Partner Jackie Vullinghs cited the app, made by Airtree's Head of Marketing and Comms, as one example of how people across the firm picked up Claude Cowork.